`agent_model_required` is the 400 error that Claude Managed Agents (beta) returns when a session create request sets `model` to `null` inside an `agent_with_overrides` object, the form used for per-session configuration changes. Every session needs a model, so `model` can't be cleared under any conditions. The field can be omitted, which inherits the agent's model, or given a value, which replaces it.